"Building Claude Commerce Agents" is an Anthropic webinar that is available on demand. Its presenter, Ali Shazal of Anthropic's Applied AI team, was billed to walk viewers through Anthropic's new blueprints for two kinds of commerce agent: consumer agents and merchant agents. Nick Hernandez, GTM Lead for Commerce at Anthropic, is listed alongside Shazal as a featured speaker.